Claude Fable 5.2, run before its release, was tested by Anthropic at three effort levels on DeepResearch Bench II, a research benchmark. Over the 44 tasks that every setting answered and the judge fully graded, it scored 54.5% at `low` ($1.50 USD per task), 55.0% at `medium` ($2.20 USD) and 57.7% at `high` ($4.86 USD). The step from `low` to `high` gained 3.3 points for 3.2 times the cost. The 0.6-point edge of `medium` over `low` had a 95% interval of -0.6 to 1.8, so it was not measurable.